Could Claude's answer already be on screen by the time the company's check says no? A developer at a public aquarium raised this while designing a service that approves staff requests, and she had sketched a way to retract answers afterward.

With Inference hooks, available only to Claude Enterprise organizations, the order is fixed. Anthropic sends the prompt frame, a JSON body with `"type": "prompt"`, to the organization's AI security server (the HTTPS service that returns allow or deny verdicts) before inference starts. It goes out exactly once for each governed inference request.

Anthropic then holds the request until one of two things happens: the server responds, or the verdict timeout elapses. Her check therefore runs ahead of the model rather than beside it, and the server needs to answer within that timeout for Anthropic to receive its verdict during the wait.